**Q: One of my Notion rows has a relation with well over 25 linked items. I believe there's a separate endpoint I need in order to read the whole value. Is that so?**

Yes. The Notion API has `GET /pages/{id}/properties/{property_id}`, which retrieves the value of a single property, and its results are paginated. The notion-api skill from the notion plugin in anthropics/claude-tag-plugins says it is needed for large values, in these cases:

- A `rich_text` or `title` property has more than 25 items.
- A `relation` property has more than 25 references.
- A `people` property has more than 25 entries.
- You want the full results of a `rollup`.

Your relation falls under the second case, so call that endpoint and page through the results.